A freelance consultant has just uploaded a client's report-writing method and wants one quick trial run before the afternoon demo. What she uploaded is a custom skill, a package of instructions that Claude can draw on, and she has its ID in `skill_id`. The Claude Cookbook custom Skills tutorial (published October 15, 2025) offers a complete test request for the Anthropic Python SDK, using the model `claude-sonnet-5-5`:

```python
response = client.beta.messages.create(
    model="claude-sonnet-5-5",
    max_tokens=4096,
    container={"skills": [{"type": "custom", "skill_id": skill_id, "version": "latest"}]},
    tools=[{"type": "code_execution_20250825", "name": "code_execution"}],
    messages=[{"role": "user", "content": test_prompt}],
    betas=["code-execution-2025-08-25", "files-api-2025-04-14", "skills-2025-10-02"],
)
```

She fills `test_prompt` with a realistic task. The rest stays as shown: the skill in `container`, the code execution tool in `tools`, a 4096 token limit and three betas.